**Moving from reading Claude Enterprise plugins to changing them**

Inspecting plugins and modifying them use different credentials. A Compliance Access Key scoped to `read:compliance_org_data` covers listing, retrieving and downloading in the Admin API's Plugins API, as long as the Compliance API is on. Once a workflow has to add a plugin, edit or remove one, adjust its installation settings, or update a marketplace's settings, it switches to an Enterprise Admin API key that holds `write:plugins`.